**`bucket_name` constraints**

`bucket_name`, a field of `provider_config` when registering an Amazon S3 bucket as External Storage for Enterprise Frontier Safeguards (beta), names the bucket for customer-owned storage. It must be globally unique and 3 to 63 characters long, using lowercase letters, digits and hyphens. The first and last characters must be a letter or digit, and dots are not allowed. If the Claude Console setup file creates the bucket, avoid the name of a bucket you already own.